**User message first, operator instruction second**

Order matters when an application inserts an operator instruction into a Claude API conversation. Suppose Claude's latest turn called a tool, and the application wants to change an instruction at that moment. It can't append the instruction behind Claude's turn. It first adds the user message with the tool results, which counts as the newest user message, and puts the `role: "system"` message after that. Getting the sequence wrong yields a 400 error. These constraints, relevant on models that accept system messages, are the system message placement rules.